**Choosing a workspace when a federation rule covers several**

When a federation rule spans more than one workspace, or all of them, something has to tell the Anthropic Terraform provider where a federation profile acts. Editing the provider block won't do that, because its argument only checks the workspace. The setting that decides is the profile file's own `workspace_id`. For a rule with a single workspace, the profile simply acts in that workspace. A token scoped to nothing but `org:admin` is treated differently, as an organization-level credential.